Every sub-agent that reads an Apple earnings report runs on the model ID `"claude-haiku-5-5"`, which is Claude Haiku 5.5, with `max_tokens` set to 2048. The ID is stored once in a constant named `MODEL_NAME` and reused in each request. In "Using Haiku as a sub-agent", the Claude Cookbook recipe dated March 13, 2024, these settings are passed to the Claude API by the Anthropic Python SDK method `client.messages.create`, with `client` created as `Anthropic()` and `messages` holding the page images and prompt:

```python
MODEL_NAME = "claude-haiku-5-5"
response = client.messages.create(model=MODEL_NAME, max_tokens=2048, messages=messages)
```